**Q: We've been on Claude Enterprise for a while with Standard and Premium seats, and our finance lead is worried that usage credits went away when the newer billing model came along. Do we still have them?**

Yes, you do. Organizations on seat-based Claude Enterprise plans, meaning the older plans with Standard and Premium seats and per-seat usage limits, have usage credit options, and those options remain in place until the organization migrates to the current usage-based billing model. The Claude Help Center article "Manage usage credits for Team and seat-based Enterprise plans" explains how the credits work on your plan. Tell your finance lead about the time limit as well: the seat-based billing model can't be continued past your next contract renewal.